**What sysVI Is and How It Divides Variation**

Anthropic's bio-research plugin, kept in the GitHub repository anthropics/knowledge-work-plugins, contains an scvi-tools skill. One of that skill's reference files, `batch_correction_sysvi.md`, covers system-level batch correction with sysVI, a method designed for integrating data across major technological or study differences.

The name sysVI stands for System Variational Inference. The reference presents it as an extension of the scVI model and names three situations that it is meant for. In the first, batch effects are very strong, as happens when data come from different technologies. In the second, standard scVI over-corrects and removes biological signal. In the third, the analyst needs to separate "system" effects from biological variation.

That third situation depends on a distinction built into the model. sysVI splits the variation in the data into two kinds. Biological variation covers cell type, cell state and trajectory. System variation covers the effects of the technology, the study and the lab.

The architecture shown in the reference follows this split. Input counts enter an encoder, which also receives the system information and is conditioned on it. The encoder produces a latent representation, called z, that is labeled as biological. A decoder then takes z together with the system information, on which it is likewise conditioned, and produces reconstructed counts. System information is therefore supplied twice, once on the way into the latent space and once on the way out, while z sits between the two as the representation of biological variation.